**Q: Writing a runbook for our Kubernetes on-call. What should they paste to see whether the Claude Enterprise MCP tunnel is connected now that it uses a forward proxy? Our Helm install isn't called `mcp-tunnel`, if that matters.**

List the gateway pods, then filter the tunnel client's logs:

```bash
kubectl -n mcp-tunnel get pods -l app.kubernetes.io/component=gateway
kubectl -n mcp-tunnel logs -l app.kubernetes.io/component=gateway -c tunnel-client --prefix --tail=-1 |
  grep -E "relay authenticated|at capacity"
```

The name does matter: substitute your own install name for `mcp-tunnel` in both commands.

Tell on-call to expect `2/2` under `READY` for each pod, `relay authenticated` lines (Anthropic accepted the connect token) that list your route names, and no `at capacity` line.